**Q: A colleague told me my Agent Skill needs a "feedback loop." Does that mean collecting user ratings?**

No, in Skill authoring the term refers to a check built into the workflow that Claude follows. The common pattern is "run validator → fix errors → repeat," and it greatly improves output quality. Claude produces something, checks it, corrects whatever the check found, and checks again before moving on.

The validator is whatever the work is tested against, and it takes one of two forms. A Skill with code can use a script, for example `python ooxml/scripts/validate.py unpacked_dir/` after an edit to a Word document's XML. A Skill without code can use a reference document such as `STYLE_GUIDE.md`, with Claude performing the check by reading and comparing.